Ben's team upgraded the model behind a Microsoft Foundry name but left the name alone so that existing scripts kept working. The name still contains the ID of the older model. Now Claude Code's auto mode fails to check some actions, specifically tool calls that a hook changed and work that comes back from a subagent.

The fix is a Claude Code update. When a gateway or Microsoft Foundry model name contains the ID of an older model than the one it serves, Claude Code v2.1.348 or later keeps auto mode's server-side checks working. With a name like that, versions before v2.1.347 can fail the checks in the two cases Ben sees. Version v2.1.347 itself should be skipped, because it can fail behind some gateways. Ben moves the team to v2.1.348 or later.